The ap-processor skill in Anthropic's small-business plugin has a rule for a vendor bill that covers several jobs when the split among them is genuinely unknown. Claude is told to code the whole bill to the most likely job, flag it as unsplit, and say so. The skill's reasoning is that "a flagged single-job coding is fixable; an invented three-way split looks correct and never gets revisited."